**Moving from Claude Sonnet 4.5 to Claude Sonnet 4.6. We never configure thinking clearing. Does anything change for old thinking blocks?**

It does. When a Claude API request omits the `clear_thinking_20251015` strategy, the default depends on the model. Claude Sonnet 4.5 and earlier keep thinking only for the turn in progress, while Claude Sonnet 4.6 and later keep all prior thinking. The other classes split similarly. Claude Opus 4.5 and later, Claude Haiku 5.5 and later, and all Fable and Mythos models keep all prior thinking. Claude Opus 4.1 and earlier and Claude Haiku 4.5 and earlier keep it only for the turn in progress. To override the default, use that context editing strategy, which is in beta and needs the `context-management-2025-06-27` header.